A sales trainer built a slide deck with Claude on Monday and wants two slides reworked on Thursday, from a fresh conversation. He assumes that he has to hunt down the original session first.

In Claude Desktop on third-party (3P), where sessions are stored on the device, that usually isn't needed. In a task, Claude can find, open, and change the live artifacts, designs, and slide decks that other sessions made on the same device. From Claude Desktop 20.3155.0 on, Claude can do this in a chat as well. There it makes most such changes without asking, and asks first in cases such as a live artifact that can use connectors.

On a version before 20.3155.0, Claude in a chat reaches only the artifacts that the chat itself made, so the trainer should make his request from a task.